A real-estate startup has a Python worker that writes listing descriptions and a TypeScript backend that answers buyer questions. Both call Claude on Amazon Bedrock's `bedrock-runtime` endpoint. The developer received one token to use in place of AWS keys and is searching both clients for the option that accepts it.

In Anthropic's Python and TypeScript Bedrock clients, such a bearer token is passed as the API key, together with the AWS region. Python imports `AnthropicBedrock` from `anthropic` and uses `api_key`:

```python
from anthropic import AnthropicBedrock

client = AnthropicBedrock(
    api_key="your-bearer-token",
    aws_region="us-west-2",
)
```

TypeScript imports the class from `@anthropic-ai/bedrock-sdk` and uses `apiKey`:

```typescript
import AnthropicBedrock from "@anthropic-ai/bedrock-sdk";

const client = new AnthropicBedrock({
  apiKey: "your-bearer-token",
  awsRegion: "us-west-2"
});
```

Each client then sends requests with `client.messages.create`. For a model numbered 4.6 or lower, such as `us.anthropic.claude-opus-4-6-v1`, the installs are `pip install -U "anthropic[bedrock]<2"` and `npm install @anthropic-ai/bedrock-sdk@0`.